**When Claude reports that a connector is custom or can't be confirmed**

A message from Claude that a connector is custom or can't be confirmed has one remedy: remove that connector and re-add it from the connectors directory, either yourself or through an Owner or Primary Owner of your organization. Self-added MCP servers and custom connectors cannot exchange files with Claude. Only directory apps whose developers have built in file support can take part in file transfers with connectors, the beta feature for sending and saving files.